**Q: My laptop has an older Terraform, and our usual Google Cloud project runs a cleanup job that prunes custom roles. Fine for EFS customer-owned storage?**

Check the first and fix the second. Enterprise Frontier Safeguards (EFS) customer-owned storage on Google Cloud Storage, a beta feature that keeps a workspace's Sealed Safety Data in your own bucket, needs Terraform 1.9 or later, so upgrade if your version is below that. Install the Google Cloud CLI too. The Google Cloud project must be one where no automation removes custom roles, grants, or buckets. A job that prunes custom roles fails that requirement.